**Q: I was looking for a tax tool called Column Tax for Claude and keep landing on something named Aiwyn Tax. Did I find the wrong thing?**

You found the right one. Aiwyn Tax is the current name of the plugin that was formerly called Column Tax, and its Claude marketplace listing shows both names: "Aiwyn Tax (formerly Column Tax)". The plugin estimates your federal and state taxes, and it does this with Aiwyn's tax engine. The listing's one-line description reads "Estimate your federal & state taxes with Aiwyn's tax engine", so both levels of tax are covered. Note that the listing's word for the result is an estimate. You can add the plugin from its marketplace page with the "Add to Claude" button.